**One turn in, and no request for guidance**

A Haiku model working as the executor in a research pipeline may finish its opening assistant turn without ever consulting the stronger advisor model attached through Claude's beta advisor tool. The client can respond to that. Before requesting the second assistant turn, your agent loop adds one more user message with a short reminder to call the advisor. This technique is the mid-conversation nudge. It is ordinary prompting done on your side of the Messages API, meant for executors that under-call, and it is not recommended when the executor is an Opus model.